# The First Four Steps of Building a Skill in the skill-creator Guide

A skill is a modular package, made of a required SKILL.md file and optional bundled resources, that gives Claude specialized knowledge, workflows and tools. The skill-creator guide explains how to build one. It is kept as `skill-creator-original.md`, a reference file in the skill-development skill of the plugin-dev plugin in the GitHub repository anthropics/claude-plugins-official. Its Skill Creation Process opens with four steps, followed by packaging and iteration.

**Step 1, understanding the skill with concrete examples.** The author forms a clear picture of how the skill will be used. Examples come directly from the user, or they are generated and then validated with user feedback. The guide permits skipping this step only when usage patterns are already clearly understood, and it says the step remains valuable for an existing skill.

**Step 2, planning the reusable skill contents.** Each example is analyzed twice: first by considering how to execute it from scratch, then by identifying the scripts, references and assets that would help when the workflow runs repeatedly. The output is a list of resources to include.

**Step 3, initializing the skill.** For a skill created from scratch, the guide says to always run this script:

```bash
scripts/init_skill.py <skill-name> --path <output-directory>
```

The step is skipped only if the skill already exists and needs iteration or packaging.

**Step 4, editing the skill.** The reader of a skill is another instance of Claude. The content should therefore concentrate on what is beneficial and non-obvious to Claude: procedural knowledge, domain-specific details and reusable assets.